Unpause does two things to a paused scheduled deployment (a cron-driven agent) in Claude Managed Agents, which is in beta. It clears the `paused_reason` field, and it resumes the schedule starting with the next scheduled occurrence. It does not go back for occurrences that passed during the pause, since missed triggers are not backfilled. The Python SDK call, for which the `managed-agents-2026-04-01` beta header is set automatically, takes the deployment ID:

```python
client.beta.deployments.unpause(deployment.id)
```